`autoInstallIdeExtension` is a Boolean global config key in Claude Code, and its default is `true`. It decides whether the `/ide` command installs the Claude Code IDE extension in a running VS Code, Cursor, or Devin Desktop when you run `/ide` from an external terminal. With `true`, `/ide` installs the extension. With `false`, it doesn't. The key goes in `~/.claude.json`, and Claude Code ignores it in `settings.json`.

```json
{
  "autoInstallIdeExtension": false
}
```